At a university lab, Hannah keeps track of which research group owns which Anthropic Workspace. The groups have labelled their Workspaces, and she wants to read those labels in Terraform. One group proposes a new label key, `anthropic-project`.

The labels are in `tags`, a read-only attribute on each entry in `items` of the `anthropic_workspaces` data source in the Anthropic Terraform provider. It is a Map of String: user-defined tags stored as string key-value pairs. Keys may not begin with `anthropic`, which rules out `anthropic-project`. A key such as `project` has no such prefix.

```hcl
data "anthropic_workspaces" "all" {}

output "tags_by_workspace" {
  value = { for w in data.anthropic_workspaces.all.items : w.name => w.tags }
}
```

This output gives Hannah every listed Workspace's tags under its name.